**Opus and Fable options for a Managed Agents dream? Full list with IDs, please.**

Dreams, the research preview memory-curation job in Claude Managed Agents on the Claude API, support five Opus models and three Fable models.

| Model | ID |
| --- | --- |
| Claude Opus 5.6 | `claude-opus-5-6` |
| Claude Opus 5.5 | `claude-opus-5-5` |
| Claude Opus 5 | `claude-opus-5` |
| Claude Opus 4.8 | `claude-opus-4-8` |
| Claude Opus 4.7 | `claude-opus-4-7` |
| Claude Fable 5.2 | `claude-fable-5-2` |
| Claude Fable 5.1 | `claude-fable-5-1` |
| Claude Fable 5 | `claude-fable-5` |

Pass the ID as `model` when you create the dream, and expect billing at that model's standard API token rates. Some Sonnet models and one Haiku model are also supported.